For a Model Context Protocol (MCP) Interest Group, the In Scope list of the charter holds two kinds of entries under SEP-2149, the Final process proposal created 2025-01-15. The first is the topic areas the group discusses. The second is the types of output it produces, such as problem statements, use cases and recommendations. An Interest Group (IG) facilitates discussion and knowledge-sharing to identify problems and gather requirements, whereas a Working Group produces concrete deliverables such as SEPs and code.